Four kinds of Bundle content depend on one organization-level capability in the Claude Tag API, a beta for Claude Enterprise organizations only. To add a repository or plugin to a Claude Tag Bundle, or to add or update a credential or domain entry, the organization must be enabled to run Claude's sessions in the cloud. Without that, the request fails with `403` and the code `remote_sessions_not_enabled`, and the Anthropic account team is who can say what the organization is able to change.